Chen's video-editing company uses Claude Platform on AWS, and he wants a Workspace encrypted with a key from AWS KMS. He is not sure what identifier to supply or which keys qualify.

In the Anthropic Terraform provider, the `anthropic_workspace` resource takes the key in `external_key_id`. On Claude Platform on AWS, the value for an AWS KMS key is the key's ARN. The organization's own key must be a single-Region key in the same Region as the Workspace.

Account location matters too. If the key is outside the Workspace's AWS account, it can be attached only by updating an active Workspace, so Chen would create the workspace first and add the key afterward.

On that platform the key is validated against the Workspace when it is attached. A key-policy problem is therefore reported as an error on that same request.